**Design note: adding Claude Code's ultrareview to a CI job**

*Goal.* Run ultrareview, Claude Code's deeper cloud review, from automation and capture its output.

*Entry point.* A script or CI job should call the subcommand:

```text
claude ultrareview
```

It blocks until the findings are available and prints them to stdout, so a later step can read them.

*Scope.* Ultrareview diffs the current branch against the repository's default branch, and it counts staged and uncommitted working-tree changes as part of the review. If a file named like a credential or key, such as `.env` or a `*.tfvars` file, has uncommitted changes, Claude Code applies the rules that govern uploading a local repository to a cloud session.

*Preconditions.* Confirm these before building the job:

- **Organization settings.** Ultrareview can't run for an organization with Zero Data Retention enabled, with the HIPAA configuration applied to Claude Code and Cowork, or with customer-managed encryption keys (CMEK). The local `/code-review` command is the way to review changes there.
- **Provider.** Ultrareview is unavailable on Amazon Bedrock, Google Cloud's Agent Platform, and Microsoft Foundry. Typing `/code-review ultra` on those providers yields a local, in-session review.
- **Authentication.** A claude.ai account is required, among other requirements.

*Alternative considered.* If the real aim is coverage of all GitHub pull requests, Code Review addresses it directly. Code Review is a managed service, separate from the `/code-review` command, that reviews every pull request on GitHub for the organization after an Owner or Claude Ship admin enables it.